**An upload event from years ago is in the feed. Is the file guaranteed to exist?**

*I figured that anything the Compliance API Activity Feed mentions is kept just as long as the event.*

There is no such guarantee, because two separate retention rules are at work. The Activity Feed, which logs resource events such as file uploads, keeps 6 years of activity regardless of your content policy. The content itself (chats, files, and projects) follows whatever retention rules your organization has configured, and the default there is indefinite. A user can also delete content sooner than those rules would. An event can therefore outlive its file, and under the default setting a chat can remain after its creation event has passed the 6-year mark.